**Worked example: a flowchart that changes hands in tldraw**

This example follows the behavior that the tldraw listing on the Claude marketplace describes. The scenario is illustrative, and each capability in it is the listing's own claim.

*The request.* A product manager is planning a sign-up process and asks Claude for a flowchart of it. Flowcharts are among the four drawing types that the tldraw listing mentions, alongside architecture diagrams, wireframes and mind maps. The listing says that a user asks for one "and it appears."

*The edit.* Looking over the result, the manager adds a step by hand. The listing states that when a user edits the drawing, the AI sees the changes in real time.

*The follow-up.* Three directions are open at this point, according to the listing:

- The AI can build on the change, for instance by extending the flow past the new step.
- It can refine what the manager altered.
- It can treat the edits as the starting point for a different task, such as a wireframe of the sign-up screen.

*The tools.* The tldraw listing names six tools in total. Three concern shapes by name: `create_shapes`, `update_shapes` and `delete_shapes`. Two mention checkpoints: `read_checkpoint` and `save_checkpoint`. The sixth is `diagram_drawing_read_me`. The listing does not say which tool is used at which moment of a session like this one.